`SDL_UpdateYUVTexture` receives a start pointer and a pitch for each of the three planes of a YUV frame in the partner-built Zoom plugin's Linux GTK example. With the frame buffer in `yuvData`, the Y plane begins at the start of the buffer and uses the full `width` as its pitch. U begins at offset `width * height` and V at offset `width * height * 5/4`, each with a pitch of `width / 2`.

```cpp
SDL_UpdateYUVTexture(m_texture, nullptr,
    yuvData,                           // Y plane
    width,                             // Y pitch
    yuvData + width * height,          // U plane
    width / 2,                         // U pitch
    yuvData + width * height * 5/4,    // V plane
    width / 2);                        // V pitch
```